The Usage and Cost Analytics API has narrower reads for a Claude Enterprise organization. Such an organization cannot split reports by API key, workspace or service tier, so per-key, per-workspace and batch-share reads do not apply to it. On a seat-based plan, `GET /v1/organizations/analytics/usage` and `GET /v1/organizations/analytics/cost` both reflect usage credits only.